A data-science team baked its favorite analysis libraries into a custom container for the place where its agents run their work. That container was built months ago. After the cluster moved to a newer version, some sessions lack features and others don't start at all.

These symptoms match an outdated sandbox image in self-hosted Claude Managed Agents on Kubernetes. A deployment that supplies its own sandbox image has an extra step in every upgrade:

1. Compare your Dockerfile with `kubernetes/sandbox/Dockerfile` in the new release's archive.
2. Rebuild your own sandbox image and push it.

The comparison shows where the team's Dockerfile differs from the one shipped with the new release. For future upgrades, the team schedules both steps while the old release is still running, which is the default timing for extra upgrade work.